An engineering manager named Tomás assumes Claude Code only helps while someone sits in an editor typing prompts. His team's slowest work happens elsewhere: in build pipelines, in Slack threads full of bug reports, and in the browser while chasing front-end problems.

Claude Code reaches those places as well. Besides its Terminal, VS Code, JetBrains, Desktop, and Web surfaces, it integrates with CI/CD, chat, and browser workflows. For pipelines, the GitHub Actions and GitLab CI/CD integrations automate pull request reviews and issue triage. For chat, Claude Tag, available on Team and Enterprise plans, routes Slack bug reports to pull requests, and Channels pushes events from Telegram, Discord, iMessage, or custom webhooks into a session. For the browser, the Chrome integration is the option for debugging live web applications. Tomás can match each bottleneck to one of these integrations.